**Aren't MCP prompt messages just sampling messages under another name?**

They are close but not identical. In Model Context Protocol (MCP) version 2026-07-28, a `PromptMessage` describes a message returned as part of a prompt. It is similar to `SamplingMessage`, with one addition: `PromptMessage` also supports embedding resources from the MCP server.

The type has two fields, and both are required. The `role` field is a `Role`, and the `content` field is a `ContentBlock`. You'll find these objects in the `messages` array of a `GetPromptResult`, which is what a server returns for `prompts/get`.

```ts
interface PromptMessage {
  role: Role;
  content: ContentBlock;
}
```